**Interview transcript: capping spend on Claude Managed Agents**

An excerpt from a practice interview about the Claude Managed Agents beta (header `managed-agents-2026-04-01`). A session is one run of an agent; a deployment fires sessions on a schedule.

**Interviewer:** A session must not spend more than five dollars. What do you send?

**Candidate:** A `budget` on CreateSession:

```json
"budget": {
  "type": "limit",
  "max_list_cost": { "amount": "500", "currency": "USD" }
}
```

The amount is an integer string counted in cents, so `"500"` is $5 and `"2500"` is $25.00. Only `USD` is accepted. It is a hard cap, measured against the session's spend at list prices.

**Interviewer:** Suppose the session is already running and nobody set one.

**Candidate:** Then that session stays without one. The field is optional but create-only. A session update can change an existing budget or remove it, and it cannot add one.

**Interviewer:** Now the same work runs every week. Where does the cap go?

**Candidate:** On the deployment. CreateDeployment takes the optional session config that CreateSession takes, including `resources`, `vault_ids` and `budget`, and the body can also hold a `name` and `async_tools`, such as `{"type": "enabled"}`. Each session that the deployment fires receives a copy of the budget.

**Interviewer:** Does the create-only rule apply there too?

**Candidate:** No. A deployment that has no budget can be given one, and a deployment whose budget was cleared can have one added again. The restriction belongs to a session's own budget.